Processing time in the Claude API's Message Batches API has a typical value and a hard upper bound. A batch is a set of Messages API requests handled asynchronously, and most batches complete within 1 hour. The maximum is 24 hours. The 1-hour figure describes most batches and not all of them, so code that waits for a batch should be able to keep waiting for as long as 24 hours.